**Background sessions and dialog commands in Claude Code**

A background session in Claude Code runs without an interactive terminal of its own. Commands that open an interactive dialog can't open it while no terminal is attached. Three are affected: `/install-github-app`, the `/mcp` settings list, and the authentication actions in the MCP server menu. Each responds with a message in place of the dialog. While a terminal is attached to the session, these commands work normally. Versions v2.1.208 through v2.1.212 refused them even with a terminal attached.